**Q: An old service of ours calls `claude-3-haiku-20240307` and every request errors. Outage?**

It isn't an outage. Claude Haiku 3, the model with the ID `claude-3-haiku-20240307`, was retired on April 20, 2026. Since then, all requests to it return an error, so retrying or waiting won't bring the service back.

The fix is to change the model your service requests. Anthropic's recommended upgrade from Claude Haiku 3 is Claude Haiku 4.5. Search your code and configuration for the retired ID, because any other job that still sends it will fail the same way.